CA revocation, which an Owner (Owner or Primary Owner) performs, is what ends Anthropic's trust in a certificate authority (CA) on a Claude Enterprise MCP tunnel. Token revocation is a separate action with a separate effect. If the token that added a CA is revoked, that CA goes on being trusted, and it keeps that status until an Owner revokes the CA directly.